**Max number of suggestions in one MCP completion response?**

The limit is 100. In the Model Context Protocol (MCP) 2026-07-28 schema, a server answers a `completion/complete` request with a `CompleteResult`, and its `completion.values` field is a required array of strings that must not exceed 100 items.

If your server finds 400 matches for an argument, it cannot put them all in `values`. Send 100 or fewer. The two optional sibling fields can describe what was left out: `total` gives the number of options available, and `hasMore` signals that options exist beyond the ones in this response. The entries themselves are plain strings such as `"flask"`, not objects.